# Worked example: error handling in a booking tool (MCP Python SDK, version 2)

This MCP tool books a meeting room through a fictional HTTP API. It assumes `mcp = MCPServer("rooms")` and an `httpx2.AsyncClient` named `api`. The API call itself is left out.

```python
from datetime import date
from typing import Any

import httpx2
from mcp.server.mcpserver.exceptions import ToolError
from mcp.types import ToolAnnotations

@mcp.tool(
    annotations=ToolAnnotations(
        read_only_hint=False, destructive_hint=False
    ),
)
async def book_room(room_id: int, day: date, hour: int) -> dict[str, Any]:
    """Book a room for one hour. Use an id from find_available_rooms."""
    try:
        response = ...  # use await api.post() to send the booking
    except httpx2.RequestError:  # the API didn't reply
        response = None

    if response is None or response.status_code >= 500:
        raise ToolError(
            "The booking may or may not have gone through. "
            "Do not retry or book another room. Ask the person to check."
        )
    if response.status_code == 404:
        raise ToolError(
            f"No room has the ID {room_id}. "
            "Call find_available_rooms to look up the room's ID."
        )
    ...  # check for other errors, then report that the room is booked
```

**Case 1: silence.** When the API never answers, `httpx2.RequestError` is caught and `response` becomes `None`. The tool has no way to know whether the room was reserved, so its message admits the uncertainty, asks Claude not to try again and hands the check to the person.

**Case 2: status 500 or above.** The API failed, and the failure may have come after the booking was stored. This case shares the first branch because a retry is equally unsafe.

**Case 3: status 404.** No such room exists, so nothing was saved. A second attempt is safe, and the message sends Claude to `find_available_rooms`, the search tool, for a valid ID.

All three cases raise `ToolError`, which marks the result as failed. Had the function returned the same wording as an ordinary string, the call would have been reported as a success.